Replies to restaurant reviews are drafted by an app running `claude-opus-5-6`. Its developer wants a second model to grade the drafts, once on every pull request and again, more carefully, on whether an apology strikes the right tone. She is unsure which model should do the grading.

That grader is the eval's judge model, and the same choice applies whether it scores one output against a rubric (pointwise) or picks between two (pairwise):

- `claude-haiku-5-5` is cheap and fast enough to run on every PR.
- `claude-sonnet-5-6` is a balanced middle.
- `claude-opus-5-6` is worth the cost when the criteria are nuanced enough that a weaker judge would miss the point.

One caution narrows her options: avoid using the exact model under test as its own judge. With `claude-opus-5-6` writing the replies, `claude-haiku-5-5` suits the PR runs and `claude-sonnet-5-6` the tone review.